# Sorting drill: Management event, Data event or neither

This drill covers AWS CloudTrail logging for Claude Platform on AWS, where Anthropic runs the Claude API and AWS handles authentication and billing. A Management event is logged by default. A Data event is logged only with explicit data event logging configuration, which adds CloudTrail charges. Sort each item before reading the answers.

1. An application sends an inference request.
2. An administrator submits a rate limit increase request.
3. A Claude Managed Agents vault operation runs.
4. A Claude Managed Agents operation runs that involves neither a vault nor a webhook.
5. A script pulls a usage and cost report.
6. A Claude Console page sends its request directly to Anthropic.
7. A telemetry destination operation runs.

**Answers**

1. Data event. Inference is missing from CloudTrail until data event logging is configured.
2. Management event.
3. Management event. Vaults and webhooks are the two exceptions within Claude Managed Agents.
4. Data event, like all remaining Claude Managed Agents operations.
5. Data event. Batch, file, skill, model and user profile operations share this class.
6. Neither. CloudTrail sees what passes through the AWS gateway, and this request bypasses it.
7. Management event, along with workspace, external key and compliance operations.

**Follow-up question.** Who switches data event logging on, and does it expose prompts? The customer configures CloudTrail inside its own AWS account. Doing so grants AWS and Anthropic no access to customer content beyond what is necessary for billing and service operation.